Moritz is an AI-native law firm that promises same-day turnaround on contracts, against what it cites as an industry standard of at least three weeks. Intake, quoting, staffing and follow-up all run in Slack, with a thread per matter and a channel per client. Claude Tag, which brings Claude into Slack channels, handles the administrative work around a case, such as follow-up questions, reminders and status updates. It can't access client documents or privileged conversations with Moritz's lawyers.